**Pause Deployment on Claude Platform on AWS**

Pause Deployment, the Managed Agents beta endpoint that pauses a configured agent instance, is reached on Claude Platform on AWS through a regional `aws-external-anthropic` host. The request is signed with AWS SigV4 and names the workspace in the `anthropic-workspace-id` header:

```bash
curl https://aws-external-anthropic.$AWS_REGION.api.aws/v1/deployments/$DEPLOYMENT_ID/pause \
    -X POST \
    -H 'anthropic-version: 2026-10-21' \
    -H 'anthropic-beta: managed-agents-2026-04-01' \
    --aws-sigv4 "aws:amz:$AWS_REGION:aws-external-anthropic" \
    --user "$AWS_ACCESS_KEY_ID:$AWS_SECRET_ACCESS_KEY" \
    -H "x-amz-security-token: $AWS_SESSION_TOKEN" \
    -H "anthropic-workspace-id: $ANTHROPIC_AWS_WORKSPACE_ID"
```